**The `scroll` action (`BetaComputerScrollInput`)**

`scroll` is an action of the computer toolset in the Claude beta Messages API, and its input type is `BetaComputerScrollInput`. It scrolls the screen at a given (x, y) pixel coordinate. When `coordinate` is omitted, the scroll happens wherever the cursor currently is. The action's description adds a warning: "Do NOT use PageUp/PageDown to scroll." This input scrolls at a chosen point:

```json
{"coordinate": [400, 300], "scroll_direction": "down", "scroll_amount": 5}
```